The internal spending dashboard for a reverse-engineering notes tool holds a single constant named "cached token price" and multiplies it by all cached traffic. Now that half the requests go to Claude Mythos 5.2 and half stay on Claude Mythos 5.1, the totals no longer match the invoice.

The fault is the single constant. A prompt cache read, meaning input tokens served from the prompt cache, is priced per model, so no one figure covers every model. Claude Mythos 5.2 bills $0.20 USD per million cache-read tokens, and Claude Mythos 5.1 bills $0.25 USD. The developer should store the rate by model ID, one entry for `claude-mythos-5-2` and one for `claude-mythos-5-1`. For 400 million cache-read tokens, that gives $80 on Claude Mythos 5.2 and $100 on Claude Mythos 5.1. Claude Mythos 5.2 is available only to organizations verified through Anthropic's verification programs.